The spreadsheet column at an agricultural co-op is headed "crop_type", so a developer used that name in the script that labels Claude projects by crop. Each attempt fails with status `400` and this message: "tags: every key must name a tag key defined in claude.ai's settings".

The script sets project tags through the Admin API, a beta feature that needs the header `ce-project-tags-2026-10-09`. A tag key is the name under which a tag value is set, and an organization's tag keys are defined in claude.ai's settings. Here `error.details.error_code` holds `unknown_tag_key`, which means that a name in `tags` isn't one of those keys.

The developer should list the organization's tag keys and copy the `key` field exactly. If the listing shows `crop` rather than `crop_type`, the script needs to map the column heading to `crop` before it builds `tags`. The error doesn't identify the offending name, so every name in `tags` needs comparing.